"Cowork in the cloud" is the setting that an Owner turns on to make Claude Cowork available on the web and in the Claude mobile app on Enterprise plans. It is off by default. More generally, Claude Cowork on web and mobile is subject to the organization's settings. Work on local files and desktop applications still requires the Claude Desktop app. The unified Claude experience, which brings Chat and Cowork together, doesn't need this setting.